# How to write the agent-facing parts of a tool spec in single-agent-loop-kit

Anthropic's single-agent-loop-kit repository, an unmaintained reference implementation for moving from subagents toward one agent loop, includes a tool specification template at `skill/templates/tool_spec.md`. These steps cover the parts of a tool that the agent reads: its description, its inputs, its failure messages and its output.

**Step 1. Start with the spec.** Complete the template first and write the code afterward. Put the tool's name in the heading, where the template shows the placeholder `verb_noun`.

**Step 2. Write the description.** The description that the agent sees has two jobs: saying what the tool does and saying when to use it. Keep it to one or two sentences.

**Step 3. Describe ids by their format.** Leave real ids out of the examples, both in the description and in the inputs. The template gives the reason directly: "The agent can quote it to a user." Where an input takes an id, explain what such an id looks like instead of pasting an actual one.

**Step 4. List the preconditions.** A precondition is a check that has to pass for the tool to do its work, and the template places these checks inside the tool. Each one is entered beside the message that comes back when it fails:

```markdown
| Check | Message returned |
| --- | --- |
| | |
```

Word every message so that the agent can either act on it or explain it to the user.

**Step 5. State what comes back.** In the "Returns" field, specify the raw data the agent needs. The template rules out returning a summary in its place.